**Five mistaken assumptions about Okta federation with the Claude API**

Workload Identity Federation lets an Okta service application trade an Okta-issued JSON Web Token for a short-lived Anthropic access token. Several plausible beliefs about it are wrong.

**"Any Okta-signed token will do."** Tokens issued directly by the org authorization server will not. You can spot that server by its token endpoint, `/oauth2/v1/token`, which has no authorization server ID in the path. Okta publishes no signing keys for those tokens, so external parties cannot validate them. Use a custom authorization server; the `default` one qualifies.

**"A machine-to-machine request can skip scopes."** Okta refuses `client_credentials` requests that lack a granted scope. The custom authorization server needs at least one scope that the service app can request, and `anthropic.access` is an example name.

**"Defining the scope finishes the job."** One more object is needed on the same server: an access policy holding at least one rule that permits the service app to request that scope.

**"`client_credentials` means storing a client secret."** The typical setup stores no shared secret. Select **Public key / Private key** (`private_key_jwt`) and register the workload's public JWK. A client secret remains an alternative where the environment can store it securely.

**"Custom claims are mandatory."** They are optional. Add one in the authorization server's **Claims** tab only when you want to match on something other than the Client ID. The Anthropic federation rule, which decides which tokens match, can then use its `claims` map or a Common Expression Language (CEL) `condition` to check it.